Clicking does nothing. An admin at a recycling-services company has made a fresh workspace for a route-notes summarizer, opened the Data retention page in the Claude Console, and found that the safeguards option won't respond. His first idea is to delete the workspace and make another.

There is a more direct path. When the **Enterprise Frontier Safeguards** card can't be selected on Claude Models on Google Cloud (Anthropic managed), the first thing to look at is the storage bucket. Enterprise Frontier Safeguards (EFS), which is in beta, requires the customer's own bucket, so the admin checks whether that bucket passed **Test setup**.

If the bucket did pass and the card still can't be chosen, the admin contacts the Anthropic account team. Meanwhile, no requests should be sent to the new workspace.